A newly appointed AI governance counsel has read enough long memos that stop without saying what could happen next. She wants a vendor contract review that ends with clear choices and still leaves the call to her.

The `vendor-ai-review` skill in Anthropic's claude-for-legal repository tells Claude to close each review with a next-steps decision tree, a set of options that follows the `## Outputs` section of the plugin's CLAUDE.md configuration. It starts from five default branches:

- draft the X
- escalate
- get more facts
- watch and wait
- something else

The skill describes these as "a starting point, not a lock-in," and Claude is to customize the options to what the review just produced. The division of labor is stated directly: "The tree is the output; the lawyer picks."